A developer whose Claude app draws SVG icons notices something odd in his eval report. Some replies have a button that previews the code block, while replies where he also attached the icon file have no such button. He had been saving each icon three ways: as a code block, an attachment and a screenshot.

This is designed behavior in the full viewer, `build-report.mjs`, of the claude-api skill's build-eval workflow. Fenced `html`, `svg` and `json` blocks inside an assistant turn's `content` get a "Render" toggle automatically. The viewer suppresses that toggle on any turn that already has attachments, which makes the structured slot the single source.

The rule is one slot per artifact. He puts each icon in `Turn.attachments`, the list of files on a trace turn, exactly once. He drops the separate screenshot and stops relying on the fenced block, and the viewer renders the attached `svg` inline.